**We set up MCP tunnels back in the research preview, and people rely on them daily. Now that the feature is GA on Claude Enterprise, will ours break, or do they get carried across for us?**

Neither happens. Anthropic's announcement of general availability says: "Research preview tunnels keep working but do not move over automatically." The MCP tunnels you created in the preview, which connect Claude to MCP servers inside your private network, continue to function. They are not migrated on their own to the generally available version on Claude Enterprise, so do not assume that yours have been moved. Access to the generally available MCP tunnels comes through your Anthropic account team, and tunnels are not available for HIPAA-ready organizations.